Mei, a product owner, asks why a security review needs an interview with her when the code is right there. The Claude Cookbook recipe "The vulnerability detection agent" (April 22, 2026) shows what her answers change. It uses the Python Claude Agent SDK with `claude-opus-4-7` to run a bootstrap-then-interview threat model in a multi-turn `ClaudeSDKClient` session. Threat T6 covers how the demo CLI `canary` handles its `argv[1]` path: no canonicalization or allow-list, so it opens symlinks and device nodes such as `/dev/zero`. In the initial draft, the agent rated the likelihood unknown, because it depended on the invoker's privilege. The refined model, written after the owner's answers, rated T6 low impact and low likelihood. The caller is already the user, so path tricks cross no privilege boundary.